# Languages and Translation in Zoom Meeting SDK Live Transcription

Live transcription in the Windows Zoom Meeting SDK turns speech into text automatically and can optionally translate it. Two methods of the caption controller, `IClosedCaptionController`, take an integer language ID: `SetMeetingSpokenLanguage()` for the spoken language and `SetTranslationLanguage()` for the translation language. The captions guide in the Zoom plugin (anthropics/knowledge-work-plugins) gives the common IDs for these methods:

| ID | Language |
|----|---|
| 0 | English |
| 1 | Chinese (Simplified) |
| 2 | Japanese |
| 3 | German |
| 4 | French |
| 5 | Russian |
| 6 | Portuguese |
| 7 | Spanish |
| 8 | Korean |
| -1 | Disable translation |

The last row names no language. Passing -1 as the translation language switches translation off, and according to the guide the application then receives closed captions without translation.

This table covers only common values. For the full set of languages supported in a particular meeting, the guide points to two methods: `GetAvailableSpokenLanguageList()` for spoken languages and `GetAvailableTranslationLanguageList()` for translation languages.

A valid ID is not the only requirement. The guide lists as a common pitfall that multi-language transcription must be enabled in the meeting settings for translation to work. Its feature-check code prints the result of `IsMultiLanguageTranscriptionEnabled()` among other flags. A setup with English speech and Chinese translation, where `g_captionController` points to the caption controller, therefore depends on that setting:

```cpp
err = g_captionController->SetMeetingSpokenLanguage(0);
err = g_captionController->SetTranslationLanguage(1);
```